**How do I break down "accuracy" when reviewing legal summaries that Claude wrote?**

Split it into two criteria and check each separately.

**Factual correctness** asks whether the summary accurately represents the facts, legal concepts and key points in the document. A sublease summary that reports the wrong monthly rent fails here.

**Legal precision** asks whether the terminology and the references to statutes, case law or regulations are correct and aligned with legal standards. A summary that misuses a legal term or names the wrong regulation fails here, even if the rent and dates are right.

These two sit alongside four other criteria you might apply to Claude's legal summarization: conciseness, consistency, readability, and bias and fairness.